A refused setup request for Claude Tag can still leave a Slack channel set up. Setting the channel up and applying its settings are two separate steps, so when only the settings are turned down, the caller receives the refusal while the channel stays set up with all settings unset. Its identifier can be read from the error at `details.slack_channel_id`. This behavior concerns the `settings` value, applied as in an update, of the Claude API's beta Set Up Slack Channel endpoint, POST `/v1/organizations/claude_tag/slack_channels`.